**I just installed the Small Business plugin and I never remember skill names. What do I say when I want help with reordering?**

Plain language is enough. The `restock` skill in Anthropic's Small Business plugin is meant to be used when an owner says things like "what do I need to reorder," "am I going to run out," or simply "restock." It also covers complaints such as "we keep running out of filters," direct requests such as "draft a PO for my supplier" (a PO being a purchase order), and cash questions such as "how much cash is sitting in the warehouse." Those phrases span running short, placing an order, and money tied up in stock, and all of them point to `restock`.